Query strings and fragments never belong in a Claude Managed Agents domain filter: `example.com/blog?page=2` is invalid because of the `?`, and `#`, `$`, `,`, `|`, `^`, `!` and spaces are barred too. A clean path such as `example.com/blog` is allowed for one tool only. Even there a bare hostname is the better option, since the provider treats the path as a URL pattern. The tool that takes a path in `allowed_domains` or `blocked_domains` is `web_search`; `web_fetch` entries must be hostnames alone.